The Appendix on pages 11-12 is an optional part of the earnings update report in the earnings-analysis skill, from the earnings-reviewer agent plugin in Anthropic's financial-services repository. If space allows, it holds detailed quarterly models: income statement detail plus cash flow and balance sheet highlights. Call transcript highlights, meaning key Q&A excerpts and notable management quotes, are optional. If peers have reported, a peer comparison covers how results compare to competitors and the market share implications. The final charts are Chart 11 (peer comparison) and Chart 12 (additional supporting charts).